**When I turn on tracing in the Claude SDK, do those client spans route through Anthropic on the way to my backend? And whose retention rules apply once spans arrive?**

OpenTelemetry spans from the Claude SDK travel directly from your environment to your exporter. That differs from API spans, which Anthropic sends to a destination, the OTLP/HTTP endpoint that you add in the Claude Console.

After delivery, the span data sits outside Anthropic, held by the service that you chose. That service's retention settings and access controls govern it, so how long spans are kept and who can read them depends on your observability provider.